**What about the last response can make a thread uncontinuable?**

*Debugging an agent loop on Claude message threads. Credentials and inputs haven't changed. What should I inspect in the prior reply when `thread_not_found` shows up?*

On message threads (Claude API, beta), four conditions of the previous response can cause that 404 on a continue request:

- A fallback model wrote it, through server-side fallback.
- It contains a `compaction` block.
- It is still generating.
- The API served it but did not store it, as with a response that ends in a tool call cut off by `max_tokens`.

The thread may also simply have expired, since the server keeps the conversation only for a short time. The error doesn't name the cause. To recover, send the full conversation in a new create request with `system` and `tools`.